Not every student can afford a private tutor, and at many universities professors are teaching six classes, coaching sports teams and left without time for research. Yet tutored students graduate faster and get better jobs. This account of a clear link between tutoring access and student success came from David James Clarke IV, who said "We wanted to make that level of personalized guidance available to everyone." Clarke is CEO of Praxis AI, maker of Claude-powered virtual teaching assistants for higher education.